Someone who deletes a Claude conversation expecting Claude to forget its contents may find those details still remembered. Removing a chat, even under a retention period, doesn't erase what Claude's memory drew from it; the fix is deleting the specific memories, and that requires memory to be turned on. A data export will contain whatever memory is saved. For Enterprise organizations, data retention policies extend to incognito chats and to chat search as well.